**Beta headers and the four oldest Opus starting models**

Beta headers aren't all required by Claude Opus 5.6, so some of the ones in existing Messages API code can go. Removing them is a migration step for code that comes from Claude Opus 4.7, Claude Opus 4.6, Claude Opus 4.5 or Claude Opus 4.1. The step covers only headers that Claude Opus 5.6 doesn't need. It isn't listed for migrations that begin on Claude Opus 4.8, Claude Opus 5, Claude Opus 5.5, or Claude Sonnet 5, 5.5 or 5.6.